A sales representative finishes a renewal call with a list of chores: correct the client's record, write a follow-up message to the buyer, tell his team in their chat channel, and get a colleague to look into a billing question. He wonders whether the assistant he uses to look things up can also carry these out.

With the Cora plugin connected to Claude, he can do more than read customer data. Cora's listing in the Claude Marketplace names the actions directly: "Update your CRM, send email and Slack, and assign tasks." Each of his chores maps to one of them. The record correction is an update to the CRM, the customer relationship management system. The follow-up goes out as email, the team note goes through Slack, and the billing question becomes a task assigned to his colleague.